**Q: What should I have ready before the onboarding interview in Anthropic's commercial-legal plugin? I'd like to gather it in advance.**

Gather recent signed agreements and, if your team has one, an escalation matrix. The cold-start-interview skill in the claude-for-legal repository calls these seed documents. It tells Claude to request 5-10 recent signed agreements, noting that more is better and that 20 gives a clearer pattern. The escalation matrix is requested only if it exists. You can supply the documents in three ways: as file paths, as Google Drive links, or as record IDs from your CLM, one of the integrations the plugin checks for.